# Questions about network access and configuration in Claude Code cloud environments

A cloud environment is the configuration that a Claude Code cloud session runs in, including its network access level, environment variables, network secrets, and setup script. Cloud sessions are available on Pro, Max, Ultra, and Team plans, and for Enterprise users with a seat that includes Claude Code.

**Can my setup script install from npm or PyPI?**
Yes, at the default **Limited** access level with **Allow package managers** checked. That combination covers common registries, including npm, PyPI, RubyGems, and crates.io.

**What happens to installs if I choose None?**
Registry installs fail at that level, except those that use a network secret, a key or token stored in the environment for a particular host.

**Do Docker image pulls follow the same setting?**
They follow the environment's access level. When you ask Claude to run `docker compose up` to start your project's services, it can pull from Docker Hub and other common registries on the default allowlist.

**Can the setup script read the environment variables I configured?**
No. The session sets them only after the script has run, so write any needed value into the script itself. For an API key or token, check first whether a network secret will do the job.

**How do I get the script into my environment?**
Add or edit your environment and select the **Setup script** row. Type or paste the script into the box, or select **Choose file** to load a text file such as `setup.sh`. The file can be up to 64 KB, and its text replaces whatever the box held. Confirm with **Add environment** or **Save changes**.